Recurring status reports in a Slack incident channel appear at the top level no more often than once an hour, in a shorter form, and shrink to a "no change" one-liner if nothing has moved. They end on their own once the incident is resolved. A report that someone requests is posted in that person's thread instead. Versions for customers, execs and support come out as material that a person reviews and then sends. These placement and cadence rules govern `incident-sitrep`, a skill in Anthropic's claude-tag-oncall plugin.